**The `bound to a different conversation` error**

`bound to a different conversation` is wording in a `400` error that the provider can return to a Claude Desktop on 3P session on models with preserved thinking. It refers to a thinking block whose earlier content has changed; on these models each block is tied to the `system`, `tools`, and `messages` that came before it. The change can happen in your LLM gateway or after a Claude Desktop update, among other causes.